An organization that wants none of the claude.ai connectors that Claude Code fetches itself doesn't have to list each one in the MCP denylist, `deniedMcpServers`, by a display name that may later change. A single setting switches all of them off: `disableClaudeAiConnectors`. Its scope is the connectors Claude Code itself fetches, and the controls for connectors in cloud and desktop app sessions are documented separately.